**Questions and answers: taking Qualified Health's Claude-powered screening beyond cardiology**

*Why did Qualified Health and the University of Texas (UT) System begin in cardiology?*
The choice was deliberate. Their platform, built with Claude Sonnet 4.5 to flag patients eligible for evidence-based interventions, started in a specialty with clear clinical guidelines, well-established diagnostic criteria, and proven interventions that have life-saving potential.

*What did cardiology screening turn up at first?*
At the University of Texas Medical Branch (UTMB), the initial wave of review found dozens of heart failure patients whose medication management had opportunities for evidence-based improvement. Cardiologists could validate these cases and notify care teams.

*Is the approach limited to the heart?*
Not according to Dr. Peter McCaffrey, UTMB's Chief Digital and AI Officer. "We started in cardiology, but this isn't just a cardiology tool," he said, pointing to a patient in GI with early cirrhosis and someone in vascular with an aneurysm never flagged. He said the information is there but lacked a scalable way to surface it, and that AI's job is to bring buried issues forward so clinicians, not AI, make the medical decisions.

*Which specialties come next?*
Following UTMB's results, the initiative began expanding system-wide. Deployments planned by the end of 2026 cover primary care, vascular, gastrointestinal, rheumatology, and neurology specialties.

*Why does the UT System want that reach?*
It regards itself as responsible for all Texans, across wide geographic, medical, and socioeconomic diversity. McCaffrey, who chairs AI work for all UT System health institutions, said scaling clinical reasoning "to everyone, everywhere is a really inherent social good."